List local sessions is an endpoint of the Claude Compliance API. It returns the local sessions of every organization that the calling key may read, ordered by `created_at` with the newest first. A client calls it with the GET method at this URL:

```
GET https://api.anthropic.com/v1/compliance/apps/sessions/local
```

A basic call adds nothing beyond its headers: it has no query string and no request body. The query parameters `created_at`, `updated_at`, `limit` and `page` are all optional, and when `limit` is left out a page holds at most 100 sessions, which is the default.